Lately many clients of one firm have been raising the same worry, and an advisor would like to mention it in a review without it looking like news about this particular family. The `/pre-meeting` skill in Anthropic's Claude for Financial Advisors plugin keeps the two apart when the meeting-intelligence connector (for example Zocks) has an insights tool.

Firm-level insights, meaning firm-wide trending topics, sentiment and referral opportunities, go in the prep document's Talking Points section. They are not folded into Since We Last Met, because they differ from "what changed for this household." If the same tool returns a household-scoped insight or sentiment result tied to this client specifically, Claude treats it as a Relationship Signal and routes it to the Relationship Signals section.